Before asking for any help, Dmitri planned to spend his Sunday retyping three moving-company proposals into one tidy template. He is relocating a small architecture office, and the proposals arrived in different file types with different layouts. He assumed that Claude would need matching documents to compare them. That preparation can be skipped. Claude works with a variety of file formats and types of data, so vendor proposals do not have to be organized or cleaned up before they are uploaded. Dmitri can add the files as he received them, using the (+) button in the chat or dragging them into the conversation, and then say what matters for his decision. Claude extracts the pricing and terms and builds the comparison spreadsheet.